Capability-first is a five-step method for choosing a Claude model for complex tasks:

1. Implement with Claude Opus 5.6.
2. Optimize the prompts using the Prompting Claude Opus 5.6 guidance.
3. Evaluate whether performance meets the requirements.
4. While refining the workflow, try a lower effort level or a more efficient model. Effort is the parameter that trades intelligence for speed and cost.
5. Move to Claude Fable 5.2 if evals at `xhigh` or `max` effort still fall short on demanding reasoning or long-horizon agentic work.